`antwork-content` is the read-only agent that owns Content Quality in the audit of the Antwork plugin for Claude. It examines hook strength, CTA (call-to-action) presence, hashtag use, character-limit fit and AI "tells" in the actual copy. `antwork-voice-analyst`, also read-only, owns Voice Consistency, which includes whether each account's posts read as one recognizable author.